Organizations with restricted changes are a group of Claude Tag organizations that can't add repositories to a Bundle. A Claude Tag Bundle can give Claude access to GitHub repositories wherever it is attached in Slack, and the Claude Tag API (beta, Claude Enterprise organizations only) updates its lists. The restriction also covers a less obvious case: replacing an `owner/*` entry, which spans every repository that Claude's GitHub App reaches in a GitHub organization, with specific repositories counts as adding them.